An engineering manager notices that developers point the Claude desktop app at all sorts of remote machines over SSH. She asks the administrator to keep those sessions on the company's development servers.

The administrator's tool is `sshHostAllowlist`, an array of hostname patterns that limits which hosts a Desktop SSH session can connect to. It belongs in managed settings only, the settings an organization deploys. The Desktop app alone reads it, and the Claude Code CLI doesn't.

While the key is unset, which is the default, any host is allowed. The exception is a third-party provider, where SSH sessions are off by default. Listing hosts narrows access:

```json
{
  "sshHostAllowlist": ["bastion.example.com"]
}
```

An empty array, `"sshHostAllowlist": []`, turns SSH sessions off. When managed sources are merged, sessions can stay on for hosts that another source lists.